**`tool_choice`, thinking configuration, `output_config.effort`: cache rules**

`tool_choice`, the thinking configuration and `output_config.effort` are Claude API request settings whose variation between requests is the likely cause when every tool-use request is a prompt cache miss. They are handled differently:

- `tool_choice`: keep it stable, or put the `cache_control` breakpoint before the variation point.
- Thinking configuration: hold it constant for the life of the cached conversation.
- `output_config.effort`, the effort level: likewise leave it unchanged for as long as the conversation is cached.